**A 5xx came back from the Claude API and my Java client gave up after one attempt. Aren't those always retried?**

Not always. Server errors in the 5xx range are among the failures that the Anthropic Java SDK retries by default, along with 408, 409, 429, connection errors and timeouts. However, a response header called `x-should-retry` outranks the HTTP status. If the header is present with `true` or `false`, the SDK uses that value to decide, so a 5xx response with `x-should-retry: false` isn't retried.

To see whether that happened, catch `AnthropicServiceException`, which every exception for an error response extends, and read the header with `e.headers().values("x-should-retry")`. That call returns the header's values as a list. The override works in the other direction too: a value of `true` leads to a retry regardless of the status.